# Code review: an MCP elicitation schema that still uses `enumNames`

A pull request for a Model Context Protocol (MCP) server adds a color question to an elicitation, a prompt that the client displays to the user. The submitted schema is:

```json
{
  "type": "string",
  "enum": ["#FF0000", "#00FF00", "#0000FF"],
  "enumNames": ["Red", "Green", "Blue"],
  "default": "#00FF00"
}
```

**Comment 1: this is the legacy form.** SEP-1330, the proposal created on 2025-08-11, classed this shape as `LegacyEnumSchema`. It keeps the values in `enum` and their display names in a second array, `enumNames`, which is a non-standard property.

**Comment 2: it is not broken under that proposal.** The legacy type exists for backwards compatibility during the migration period. Implementations that use `enumNames` continue to work until a protocol-wide deprecation strategy is implemented and the schema is removed. SEP-1330 is Final and records only the design as accepted, so the current MCP specification is where the authoritative status is found.

**Comment 3: suggested rewrite.** The titled single-select form places each value beside its label. `const` holds the value, `title` holds the display name, and `default` still names the value `"#00FF00"` and not the label.

```json
{
  "type": "string",
  "oneOf": [
    { "const": "#FF0000", "title": "Red" },
    { "const": "#00FF00", "title": "Green" },
    { "const": "#0000FF", "title": "Blue" }
  ],
  "default": "#00FF00"
}
```

**Comment 4: why change it.** The proposal's first reason was standards compliance: these patterns align with the official JSON Schema specification and work with existing JSON Schema validators. Its second was flexibility, since plain enums and enums with display names are both covered for single and multiple choice. Should this field later need several picks, a client implementation in fast-agent showed that a group of checkboxes costs minimal overhead compared with a single checkbox.